**"This device needs to be managed before you can install apps."**

Company Portal can show this message when an employee tries to get Claude for Intune, the managed Claude app for iPhone and iPad. The fix is for the employee to install the app directly from the App Store. Intune is unable to install apps added with the type "iOS store app" on one category of device, namely those enrolled with Apple User Enrollment.